**Q: My understanding is that openshell-policy won't serve a session by default if its agent has MCP servers or web tools. Have I got that right?**

You have. MCP and web tools bypass the OpenShell sandbox: Managed Agents dials MCP servers itself, and web search and web fetch run on Anthropic's side. The openshell-policy reference in anthropics/claude-quickstarts therefore does not govern them, and it does not admit them either. A session whose resolved agent has either kind of tool gets no worker unless its profile, the setup for that kind of agent, accepts them by setting `outside_routes`. The check, `admit`, looks when a work item arrives, so a session updated afterwards is caught at the next one.